A 10% gain in next-day retention, measured across 4,000 users, followed once a health app had Claude's large context window process its onboarding flow. A 3-4% lift in first-conversation conversions came after the same app switched from Claude Sonnet to Claude Opus. Both numbers are reported in the Claude customer case study on Juno, a voice and text assistant for people living with chronic illness.